Before the first scientist points Claude Science at a controlled-data folder, three functions (quality, IT security and data privacy) should review three things: the install footprint, the network allowlist and the compute-dispatch targets. Anthropic gives this advice for groups handling NIH-controlled data, patient-level data, or sponsor IP that cannot leave the lab's machines. Its Claude Science adoption roadmap says such groups can deploy the product where a SaaS offering would not be deployable, because it runs locally under what the roadmap calls the local-daemon model.